A no-op or majority-class baseline that lands well above chance on an eval is a warning: part of the score comes from something other than solving the task. The cause may be a surface pattern, such as how long the questions are, which keywords appear, or the order in which options are listed. Patterns that a trivial baseline can exploit in this way are called annotation artifacts.